**`close()` on a browser toolset driver**

`close()` shuts down a browser toolset driver in the Anthropic Python SDK, that is, a subclass of `BetaAbstractBrowserToolset20260801`. An override should call the base method before anything else, since the base `close()` waits for calls that are still in flight. The backend, your own connection to the browser, is closed after that:

```py
def close(self) -> None:
    super().close()  # first: it waits for calls in flight
    self.backend.close()
```